**Fields that older `anthropic_cloud` records may lack (Claude Compliance API)**

`init_script_sha256`, `init_script_size_bytes`, `num_environment_variables` and `num_packages` are optional fields of the `anthropic_cloud` config, which summarizes an Anthropic-hosted environment in activities from `GET /v1/compliance/activities`. They report the init script's digest, the init script's size, the count of environment variables and the count of package specs. In the Claude Compliance API, each may be absent on activities recorded before that field was introduced.